Failing fast has a price in a Claude fast mode fallback. To switch to standard speed the instant a rate limit error appears, the first `speed: "fast"` request must skip the Anthropic SDK's automatic retries. Skipping them also removes the SDK's retries for overloaded and internal server errors, so the application has to resend those requests itself. The single setting behind both effects is the retry count, `max_retries` in Python, set to `0`.